Ahead of a Monday sales meeting, the head of a catering company wants three answers: where each potential booking stands, which ones are worth the most, and which seem to have stopped moving.

Since the company tracks its sales in ActiveCampaign, the ActiveCampaign plugin for Claude offers a slash command that lines up with those questions:

```
/deal-pipeline-review
```

A pipeline is the series of stages that a deal passes through. The command reviews the deal pipeline's structure and surfaces deals by stage, top deals by value and likely stuck deals. Deals by stage answer her first question, top deals by value answer the second, and the third is met by deals flagged as likely stuck, which is the plugin listing's own wording.